**`anthropic-workspace-id`: credentials and coverage**

`anthropic-workspace-id` is a header that the Claude API started returning on August 11, 2026. It reports the workspace to which the request's credential resolved, as an ID with this prefix:

```
wrkspc_
```

The credential can be an API key or an access token. The organization's default workspace is covered too, so requests that resolve to it also carry its ID in the header.